A student building a capstone project wonders what background material Claude can draw on while helping with her Zoom app, and whether it will all come up at once when she describes her idea.

In the Zoom plugin from anthropics/knowledge-work-plugins, the entry skill `start` lists eight supporting Zoom references: `general`, `rest-api`, `meeting-sdk`, `video-sdk`, `webhooks`, `websockets`, `oauth` and `zoom-mcp`. The skill attaches a condition to that list: "Use these only after selecting the workflow." A workflow here is one of the skills the request gets routed to, such as `build-zoom-bot` or `setup-zoom-oauth`. When she runs `/start`, Claude is told to settle the workflow first. The eight references come into play afterward, once it is clear which path her capstone app is taking.